TypeScript applications that reach Claude through Amazon Bedrock, Vertex AI or Microsoft Foundry cannot get refusal fallback from the server, because the beta `fallbacks` parameter is not available there. Claude Platform on AWS is a slightly different case: the parameter is simply not listed for it. On each of these platforms, fallback after a refusal is set up on the client side instead, by registering the SDK's `betaRefusalFallbackMiddleware` on the client.